**I'm writing the scroll handler for Claude's computer use tool. What does it have to cover, and what if the target app just sits there?**

Your handler needs two things from the scroll action: a direction and an amount. Four directions are supported, namely up, down, left, and right, so implement horizontal movement as well as vertical. Since computer use is a client-side tool, your application is what performs the scroll in the environment you control. Scrolling reliability is one of the tool's known limitations, and in some applications the action doesn't take effect. Keyboard alternatives can help in that case. Page Down is the example Anthropic gives, so a prompt for such an app can tell Claude to page with the keyboard.